**GitHub CLI sign-in for Claude Desktop's local GitHub connector**

GitHub CLI (`gh`) sign-in is how users authenticate the built-in GitHub connector when its `managedMcpServers` entry has no `clientId`. It requires Claude Desktop 20.10192.0 or later, on third-party inference. First the user logs in on the device:

```bash
gh auth login
```

For a GitHub Enterprise Server instance or a tenant on `ghe.com`, the user adds `--hostname` and the host's name. Next the user connects the GitHub connector in Claude Desktop, which asks **Connect with your GitHub CLI sign-in?** and names the GitHub account. Clicking **Connect** completes the sign-in.